Code that already handles MCP (Model Context Protocol) messages such as `notifications/resources/updated` or the `list_changed` family needs no rewrite of those handlers when events are introduced, since none of the existing messages is altered. Everything new arrives as additions: `events/` methods, `notifications/events/` notifications, five error codes, and a single optional field on the filter of `subscriptions/listen`. This backward-compatible, additive design is that of SEP-3415, the Events extension created on 2026-10-05.